**The sentinel demo in the Claude Cookbook cost optimization guide**

The Claude Cookbook cost optimization demo (August 2026) sent a corrupted insurance claim record to the Claude API twice, asking each time for an adjudication memo. Without a sentinel, the call generated 2,890 output tokens and cost $0.1281. The second call told the model to emit the marker `<CANNOT_REVIEW>` on malformed input and registered that string as a stop sequence, which halts generation when it appears. That call generated 13 output tokens for $0.0564, which was 56% cheaper.